What changed, why it changed, how to test it, and which issues it relates to: a contributor should answer these four points when writing up a pull request for Claude Cookbooks. The last point is answered with issue numbers. The list appears under the pull request guidelines of the contributing guide that Anthropic keeps in the GitHub repository anthropics/claude-cookbooks.